A production supervisor types, "Pull last month's production together with the ERP," and wants to know what happens next and in what order.

The data-consolidate skill in Anthropic's Claude for Manufacturing plugin lays out this quick-start sequence:

1. Read the export folder and identify each file by name and header signature.
2. Report each source's timestamp and coverage window before joining anything.
3. Pull the ERP (NetSuite or Infor M3) and any live CMMS (maintenance system) connector, scoped to the same window.
4. Normalize keys, logging every rule that fires.
5. Join around the five anchors: part, production work order, sales order, lot, asset.
6. Classify every mismatch, propose each fix, and apply nothing without a yes.
7. Emit the dataset and the data quality report.

With this order, the supervisor sees how fresh each source is before any join takes place.